Which lines in a project were written with some other Claude model in mind? A developer can have Claude Code answer that question instead of combing through files by hand. One command reads the prompts along with the code that builds the requests and reports the mismatches. It is the `prompt-audit` command of the Claude API skill, which ships with Claude Code:

```text
$ claude
> /claude-api prompt-audit
```